**Decision guide: should this Claude tool use eager input streaming?**

For streamed Claude API requests, the default recommendation is to set `eager_input_streaming: true` on each user-defined tool, so that long inputs such as file bodies arrive as they are generated. Three questions settle an individual case.

**Can the client cope with bad JSON?** Once buffering is off, the API neither validates nor coerces the parameter, except for `strict: true` tools on Claude Opus 5.6 and Claude Sonnet 5.6, which are still checked. The collected `partial_json` fragments may stop mid-parameter at `max_tokens` or be invalid JSON from the model. A client with no way to handle that should leave the flag off. Turning it off does not repair a malformed parameter, however: the buffered default would deliver the same broken value as a single string. Eager mode relocates the failure to the client and does not cause it.

**Does the tool helper check its input?** Several tool-runner (beta) helpers leave gaps. A required field can be absent and still pass through Go's struct tags, Java's annotated classes and Ruby's `BaseTool`. PHP's `BetaRunnableTool` and TypeScript's `betaTool()` pass any parsed result to `run`. With these, choose between validating inside `run` and omitting the flag for that tool.

**How is the flag written in the chosen SDK?**

- Python: `@beta_tool(eager_input_streaming=True)`.
- TypeScript with `@anthropic-ai/sdk` 0.136.0 or later: an `eager_input_streaming` option on `betaZodTool()` or `betaTool()`.
- TypeScript before 0.136.0: `const tool = { ...betaZodTool({...}), eager_input_streaming: true }`.
- Go, Java, Ruby, C#, PHP: a tool param field, appearing as `EagerInputStreaming`, `.eagerInputStreaming(true)`, `'eagerInputStreaming' => true` or `eager_input_streaming:` according to the language.
- Ruby `BaseTool`: `tool_options eager_input_streaming: true`.